# How to Gather Conditional Values for a Rivet `.env` File

These steps follow the Rivet SDK environment variable reference in the partner-built Zoom plugin for Claude. They cover the values that only some Rivet-based Zoom integrations need, so skip any step whose condition does not match your app.

1. **If the app has a receiver flow, copy the Secret Token.** In the Zoom App Marketplace, open the Feature / Event Subscriptions / Access page and put the Secret Token in `RIVET_WEBHOOK_SECRET_TOKEN`. This secret is what verifies webhook requests.

2. **If the app uses Server-to-Server (S2S) OAuth, copy the account ID.** Open the Server-to-Server OAuth app in the Marketplace, go to App Credentials, and set `RIVET_ACCOUNT_ID`. S2S module clients are the only ones that need it.

3. **If the app uses User OAuth, copy the Redirect URL.** It is under OAuth settings in the Marketplace. Place it in `RIVET_REDIRECT_URI`, the redirect URI for the install/callback flow.

4. **Still for User OAuth only, create the state store secret.** There is nothing to copy from the Marketplace here. Generate the signing secret yourself, keep it in a secret manager, and supply it as `RIVET_STATE_STORE_SECRET`.

5. **If the app uses Rivet's `videosdk` module, check the credentials.** The module's constructor has fields named `clientId` and `clientSecret`, yet they map to the Video SDK credentials for the app type you configure. Validate them against the current Video SDK credential model before release.

The reference's own sample shows the two User OAuth lines with placeholder values:

```env
RIVET_REDIRECT_URI="http://YOUR_DEV_HOST:4002"
RIVET_STATE_STORE_SECRET="replace-me"
```